**Asynchronous work and stored data in Claude batch processing**

An ordinary Messages API call returns its response immediately. The Message Batches API on Claude Platform separates submission from retrieval. A developer sends many Messages requests together as one batch, the system handles each request independently, and the developer polls for status and downloads the results once processing has ended. Most batches finish in under an hour, though processing can take up to 24 hours.

During that gap the data has to be kept somewhere. The prompts wait to be processed, and the finished responses wait to be collected. Asynchronous processing therefore requires server-side storage of both inputs and outputs, lasting until the batch completes and its results are retrieved.

The storage has a time limit. Request data and response data are kept for up to 29 days, counted from the creation of the batch. The relevant timestamp is `created_at`, not `ended_at`, so a batch that took 20 hours to process has used part of its window before any download begins. After 29 days the results can no longer be downloaded.

Two data-handling statuses apply to the `/v1/messages/batches` endpoint:

| Item | Status for batch processing | Details |
| --- | --- | --- |
| Zero data retention (ZDR) | Not eligible | 29-day retention; asynchronous storage required |
| HIPAA | Not eligible | — |

The ZDR status follows from the mechanism above, since a feature that must hold prompts and responses between submission and retrieval retains data by design. The HIPAA status is a separate item, and batch processing is not eligible for that coverage either.

While stored, a batch and its results are isolated within the Workspace that created them. Only API requests in that same Workspace, or users with permission to view Workspace batches in the Console, can reach them.